Any feature of the Zoom Video SDK can be built with the same three moves, according to the partner-built Zoom plugin's `video-sdk/linux` skill in anthropics/knowledge-work-plugins. A developer first obtains the relevant singleton object (SDK, helpers, session, users), then writes a delegate containing the event callbacks, and finally subscribes and starts using it. The skill summarizes this formula as Singleton → Delegate → Subscribe and documents it in `concepts/sdk-architecture-pattern.md`, which it labels its master document.